Hannah has just started coordinating a Model Context Protocol (MCP) Interest Group. She is unsure which choices are hers. She has been holding back the agenda for next month while waiting for someone to approve it, and she also has a question about who may decide what.

The MCP Governance Working Group sets the governance framework that all Working Groups and Interest Groups inherit: the charter template, decision rights, and meeting requirements. Internal operations stay with each group, which runs its own meetings, prioritisation, and member coordination. Hannah's group can therefore set its agenda and order its priorities itself, within the inherited meeting requirements. Her question about decision rights is a governance question, and Interest Groups route those to the Governance Working Group. The Governance Working Group also coordinates with other groups on governance processes that affect them.